**`BetaCacheMissReason` (Claude beta Messages API)**

`BetaCacheMissReason` is a union type in the Claude beta Messages API, so a value of this type is one of several alternatives. There are six alternatives in all. Among them are `BetaCacheMissModelChanged`, `BetaCacheMissSystemChanged` and `BetaCacheMissToolsChanged`, with three more types completing the set.

```
BetaCacheMissReason = BetaCacheMissModelChanged or BetaCacheMissSystemChanged or BetaCacheMissToolsChanged or 3 more
```